A test runner reports "unit tests passed" and then "integration tests started" for the same async tool call, after its first running result and before Claude has responded to either update. In the Claude Messages API, these two progress updates go out as one `tool_result` that holds both outputs and uses the newer one's `status`. Sent as separate blocks with no response between them, they trigger the 400 error `each tool_use must have a single result`.

```json
{
  "type": "tool_result",
  "tool_use_id": "<id of the call>",
  "status": "running",
  "content": [{"type": "text", "text": "Unit tests passed. Integration tests started."}]
}
```